**Q: I get pulled into meetings constantly. What happens to my answers if I have to stop the commercial-legal setup halfway?**

Say "pause", "stop" or "let me come back to this" and they get saved. The cold-start-interview skill of the commercial-legal plugin (anthropics/claude-for-legal) then has Claude write a partial configuration to `~/.claude/plugins/config/claude-for-legal/commercial-legal/CLAUDE.md`. A comment at the top of that file records where you stopped:

```
<!-- SETUP PAUSED AT: [section name] — run /commercial-legal:cold-start-interview to resume -->
```

Fields you haven't answered yet are marked `[PENDING]`. That marker is distinct from `[PLACEHOLDER]`, so don't treat the two as interchangeable when you open the file.